Step 1 of Sign in with Claude (beta) runs inside the app when that app waits for the result. The app creates `state`, `nonce`, and the code verifier, stores them, and opens the authorization URL in a browser. It later receives the callback and checks `state` and `iss` (the issuer) itself. A confidential client puts the values in the URL, because a pushed authorization request needs a client assertion, a short-lived JWT that the app doesn't hold.